**Q: Ran the `cp` restore line Claude Code suggested for my corrupted `~/.claude.json`. Same error again. Now what?**

Open `~/.claude.json` first. If it still has your configuration, fix its JSON by hand. If you can't fix it, look in `~/.claude/backups/` for another `.claude.json.backup.<timestamp>` file and copy it over `~/.claude.json`. When there is no other backup, rename the file.

Renaming has a cost: with no file at `~/.claude.json`, Claude Code starts with default settings and none of what the file held, namely account details, MCP servers, and per-project state. These same steps apply when the corruption output contains no `cp` line at all.